**Metricool Social Media Management: an overview of the Claude plugin**

Metricool Social Media Management is a plugin listed in the Claude marketplace. Its maker is Metricool Software S.L., and its purpose is to provide guided skills for using Metricool inside Claude. The listing names three jobs that those skills cover: scheduling a first post, reading how a user's social accounts did in the last 30 days, and finding the best times to post on each network.

Three skills come with the plugin, and their names line up with those jobs. The one called metricool-get-started deals with setup and the first post, metricool-insights deals with account results, and metricool-best-time deals with posting times.

All three skills reach Metricool by the same route. They work through the Metricool connector and through the user's own Metricool sign-in.

The marketplace listing also shows a developer tier, which for this plugin is "Verified." According to the marketplace, Verified plugins come from developers whose identity Anthropic has verified. The label therefore concerns who the developer is, and the developer named on this listing is Metricool Software S.L.